Before a weekend study session, Diego wants to know what he must have ready to follow Anthropic's ticket-sorting tutorial. He knows some Python, and he worries that he has to sign up for a second service just to turn text into vectors.

The tutorial is the Claude Cookbook guide "Classification with Claude" (May 19, 2024). It expects three things: Python 3.11+ with basic familiarity, an Anthropic API key, and an understanding of classification problems. A VoyageAI API key appears in the prerequisites as optional. The reason is that the guide's embeddings, the vector representations of text used for similarity search, are pre-computed. Diego can therefore skip the VoyageAI key, confirm that his Python version is 3.11 or later, and place his Anthropic key in the `ANTHROPIC_API_KEY` environment variable, which the guide's setup code reads.